**Pre-mortem: how a sandbox account could break EFS customer-owned storage**

In a pre-mortem, a team imagines that a project has failed and works backward to the cause. This one concerns customer-owned storage on Amazon S3, part of Enterprise Frontier Safeguards (EFS), which is in beta. The feature moves a workspace's Sealed Safety Data into a bucket in your own cloud account. You create the bucket, connect it in the Claude Console, and confirm that the data arrives.

*Imagined failure.* An engineer picks a shared test account because it is available. She updates the cloud organization's policies to allow access from select external accounts, creates the bucket and its encryption key, and then creates the roles through which Anthropic reaches the bucket. Weeks later, a cleanup job in that account removes one of the roles, and the bucket stops working.

*What the failure shows.* The bucket itself was never touched. Customer-owned storage depends on the bucket, the key and the roles, and losing any one of them is enough to stop it. Some test accounts run this kind of cleanup, and the team that manages the account is the one to ask.

*Was the shared account forbidden?* No. An account that holds other buckets is allowed. Anthropic's recommendation, however, is a dedicated account that holds only this bucket and that no other Anthropic organization has used for customer-owned storage.

*Preventive actions.*
- Ask the account's managers whether any automation deletes buckets, keys or roles.
- Prefer a dedicated account.
- Settle both points before first use, which ties the bucket to one Anthropic organization. That tie should be treated as permanent.